A community choir's rehearsal helper has no real calendar behind it yet. Its volunteer developer wants stand-in answers for "add a rehearsal" and "what's on that day", plus a sensible reply for any action it doesn't recognize.

Anthropic's tool-using agent tutorial for the Claude API uses one Python function for every tool (an action that Claude can ask the code to run). It branches on the tool's name and returns a dict:

```python
def run_tool(name, tool_input):
    if name == "create_calendar_event":
        return {"event_id": "evt_123", "status": "created", "title": tool_input["title"]}
    if name == "list_calendar_events":
        return {"events": [{"title": "Existing meeting", "start": "14:00", "end": "15:00"}]}
    return {"error": f"Unknown tool: {name}"}
```

The last line covers names that match neither branch. Whichever dict comes back is serialized with `json.dumps(result)` and placed in the `content` of a `tool_result` block, which carries the outcome to Claude, `claude-opus-5-6` in the tutorial's requests.